Run-shaping lines are system prompt instructions that affect how a dynamic workflow run in Claude Managed Agents (beta) does its work. They come in four kinds: a second look, in which another agent reviews every item; a rule for what happens when an agent fails; an instruction to pass the date and time to the run's agents; and a time limit for the run. They take effect because the agent writes the workflow from what its prompt says. Each is added only when the job calls for it, in wording that fits the agent's domain.